An architecture firm's administrator wants Claude kept entirely away from an old document server and writes a rule listing every HTTP method the field accepts. That leaves a gap. In the Claude Tag API (beta, Claude Enterprise organizations only), the `methods` field of a domain entry takes seven values: `GET`, `HEAD`, `POST`, `PUT`, `PATCH`, `DELETE` and `OPTIONS`.

A block entry, meaning a domain entry with the action `{"type": "block"}`, stops only the methods named in it. With all seven listed, a request using a different method such as `PROPFIND` still isn't blocked. Setting `methods` to `null` closes the gap, because the entry then blocks every method:

```json
{
  "match": {
    "hosts": ["archive.example.com"],
    "methods": null
  },
  "action": {"type": "block"}
}
```